Before a request leaves your application for the Claude API, inspect its three required parameters. Confirm that `messages` contains at least one entry, that `max_tokens` is an integer greater than zero, and that `model` holds a valid model ID. These pre-send checks are the recommended defense against HTTP 400 Bad Request responses, which carry the error type `invalid_request_error`.